**Gateway-side search for Claude Desktop on 3P**

Gateway-side search is web search handled by a custom gateway that serves as the inference provider for Claude Desktop on third-party (3P). It is set up in the gateway's own configuration, and its search backend is whatever the gateway is wired to. With a gateway as the provider, the server-side Web Search tool is available only under one of three conditions: the gateway implements Anthropic's `web_search` server tool, it passes the tool through to a provider that implements it, or it runs the search itself.